The saas-msa-review skill in Anthropic's claude-for-legal repository covers the case where the team's playbook is silent on a SaaS-specific term that comes up in a review. Its examples are the maximum acceptable auto-renewal notice window and whether vendor retention of anonymized derivatives is acceptable. Claude is told to ask for the team's position, record the answer in the file below, and proceed:

```
~/.claude/plugins/config/claude-for-legal/commercial-legal/CLAUDE.md
```